**Year-over-year risk comparison in the Research Desk scorecard**

Boilerplate about risk does not pass grading in the Research Desk, the Claude Managed Agents workshop sample in Anthropic's anthropics/cwc-workshops repository. An analyst agent covering a ticker is expected to compare the filing with the prior year's filing and record real differences in the scorecard field `risk_factor_changes`. Stating that nothing material changed is also acceptable there. Separately, the `top_risks` field has to reflect what the filing's Item 1A says. The rubric file `research-desk/prompts/analyze_rubric.md` groups both requirements under the name "Risk work is comparative".